**My understanding is that with Workload Identity Federation my OIDC JWT goes straight to the Claude API as the credential. Correct?**

Not quite: the JWT is traded for a different token first. The Anthropic SDK sends your identity provider's JWT to `POST /v1/oauth/token`, using the `jwt-bearer` grant defined in RFC 7523. Anthropic then runs two checks. It verifies the JWT against the issuer's JWKS (the provider's public signing keys), and it tests the JWT against the match conditions of your federation rule, the resource that binds an issuer to a service account. When both pass, you receive a short-lived access token of the form `sk-ant-oat01-...`. That token acts on behalf of the service account that the rule targets, and it is what the SDK sends on Claude API requests.